The Vibe.co connection does more for Claude users than report results and target audiences. With the streaming TV platform connected, Claude can build and edit campaigns and strategies, and it can upload video creatives. It can also browse TV inventory and search locations. For questions, Claude can get answers from the Vibe help center. Vibe.co's Claude marketplace listing names each of these under "What you can do."